**Q: Scenario toggle is in. What does the 3-statement-model skill have Claude test to show it works?**

A: The 3-statement-model skill in Anthropic's anthropics/financial-services repository lists four scenario audit checks for a model with Base, Upside and Downside cases. First, the toggle, a dropdown in the Assumptions tab, must switch all statements. Second, the balance sheet must balance in all scenarios. Third, cash must tie out, which in this skill means that ending cash on the Cash Flow Statement equals cash on the Balance Sheet. Fourth, the hierarchy Upside > Base > Downside must hold for net income, EBITDA, FCF (free cash flow) and margins.